**Which IDs go in the URL when I fetch a tunnel certificate from the Claude API?**

*I'm new to this and have two values, one starting with `tnl_` and one starting with `tcrt_`. Which goes where?*

The prefixes tell you. Get Tunnel Certificate, an endpoint of the Claude Tunnels API, has two path parameters, and both are strings:

- `tunnel_id` is the ID of the tunnel, which looks like `tnl_...`.
- `certificate_id` is the ID of the certificate, which looks like `tcrt_...`.

They fill in this path, tunnel first:

```
GET /v1/tunnels/{tunnel_id}/certificates/{certificate_id}
```

Add the `anthropic-beta: mcp-tunnels-2026-06-22` header too, because the Tunnels API requires it. The API is in research preview and may change without a deprecation period.